**Q: I figured subscriptions and payment intents would get matching sets of tools in the Chargebee plugin for Claude, with retrieve and list for each. Is that how it's set up?**

Not quite, because the two groups differ in size. The Chargebee plugin's listing in the Claude marketplace shows three subscription lookup tools:

- `subscription_lookup-retrieve_subscription_tool`
- `subscription_lookup-list_subscriptions_for_customer_tool`
- `subscription_lookup-list_subscriptions_tool`

For payment intents, the listing shows a single tool:

- `payment_intent_lookup-retrieve_payment_intent_tool`

Subscriptions therefore have one retrieve tool and two list tools, one of them named for listing a customer's subscriptions. The `payment_intent_lookup` group has a retrieve tool and no list tool.